The `read_resource` tool in Claude's Microsoft 365 connector reads an item by its URI. For work or school accounts, the delegated Microsoft Graph permission it needs changes with the item. Files use `Files.Read.All`, and SharePoint pages use `Sites.Read.All`. Email uses `Mail.Read`, or `Mail.Read.Shared` for shared mailboxes. Calendar events use `Calendars.Read`, or `Calendars.Read.Shared` for shared calendars. Teams chats use `Chat.Read`, while Teams channels use `ChannelMessage.Read.All`. Meeting transcripts need two permissions together: `OnlineMeetings.Read` and `OnlineMeetingTranscript.Read.All`.